The team behind a warehouse inventory app added a function for checking stock levels to their Claude API requests. Claude answers stock questions without ever calling it, although the definition goes out with every request.

When Claude never calls a defined tool, there are two likely causes. The first is a tool name collision, so the developer should scan the whole tool list for duplicate names, for instance an older helper that carries the same name as the new stock function. The second is an overly generic schema, the description of the tool's inputs. A stock tool whose only input is a free-text field called "query" fits that description. Adding `input_examples` to the tool makes the intended use concrete, for example by showing an input with a product code and a warehouse location.